**Should every row of my eval contain the complete prompt?**

I assumed each test case for Claude had to hold the whole prompt text, instructions included, so I have been copying the same paragraph into every row. Is that how it's done?

It doesn't have to be. The Claude Cookbook recipe "Building evals" (March 3, 2024) says that the input column of an eval often contains a set of variable inputs, which get fed into a prompt template at test time. The template carries the fixed instructions, and each row supplies only the part that changes. In the recipe's example, a row's input is a statement such as "The animal is a human.", and the template wraps it in instructions asking Claude how many legs the animal has.